**Running a Claude Enterprise MCP tunnel on several Docker Compose hosts**

Planning for three Linux hosts? Only the first is set up by writing the deployment files: `.env`, `docker-compose.yaml`, and the `config` and `data` directories. The second and third follow the separate add-a-host procedure, which copies the first host's files. Making those files meet the organization's security requirements is the job of whoever deploys the tunnel stack, because what Anthropic documents is a reference deployment.